`deconvolve_spatial`, the DestVI pipeline function in the scvi-tools skill (Bio-Research plugin, anthropics/knowledge-work-plugins), begins by subsetting the single-cell reference and the spatial data to their common genes, and it copies `X` into a "counts" layer wherever one is missing. It then trains CondSCVI, the reference model that DestVI requires, builds the DestVI spatial model from it, trains that, and retrieves per-spot cell type proportions.

```python
scvi.model.CondSCVI.setup_anndata(adata_ref, layer="counts", labels_key=cell_type_key)
ref_model = scvi.model.CondSCVI(adata_ref, n_latent=n_latent)
ref_model.train(max_epochs=max_epochs_ref)

scvi.model.DestVI.setup_anndata(adata_spatial, layer="counts")
spatial_model = scvi.model.DestVI.from_rna_model(adata_spatial, ref_model)
spatial_model.train(max_epochs=max_epochs_spatial)

proportions = spatial_model.get_proportions()
```